**Log pipeline, collector, and tracing backend: who sets telemetry retention**

Your log pipeline, your OpenTelemetry collector, and your tracing backend determine how long the log, traces, and metrics of a self-hosted Claude Managed Agents server are kept. The server, which you run yourself in this deployment, holds none of this material. It keeps no log files, and it stores neither traces nor metrics. The retention period of each is whatever the receiving system applies.